**Onboarding note for a developer joining a C# project that calls Claude**

Welcome aboard. Our application talks to the Claude API through the Anthropic C# SDK, and this note covers where the library comes from and what its version number controls.

Two addresses are worth bookmarking:

| What | Where |
| --- | --- |
| NuGet package, named `Anthropic` | https://www.nuget.org/packages/Anthropic |
| GitHub repository | https://github.com/anthropics/anthropic-sdk-csharp |

The library requires .NET Standard 2.0 or later. To add it to a new project, run:

```bash
dotnet add package Anthropic
```

A basic call looks like this, with the client reading its API key from the `ANTHROPIC_API_KEY` environment variable:

```csharp
using Anthropic;
using Anthropic.Models.Messages;

AnthropicClient client = new();

MessageCreateParams parameters = new()
{
    MaxTokens = 1024,
    Messages = [new UserMessageParam { Content = "Hello, Claude" }],
    Model = Model.ClaudeOpus5_6,
};

var message = await client.Messages.Create(parameters);
```

Notice that nothing in this code names a Claude API version, the identifier for a version of the API itself. The installed package settles it. The request uses whichever API version was current when the package's major version, the first number in its release number, was released. When someone asks which API version we run on, look at the major version of `Anthropic` that the project references.

You will also be asked to review dependency updates. The SDK treats backward compatibility as a serious matter, so that developers can depend on upgrades going smoothly. Don't read that as a guarantee, because certain backward-incompatible changes may still be released as minor versions. Build and test each update before approving it.